**Design note: loading Claude cost breakdowns into a reporting table**

Our job pulls monthly spend from `GET /v1/organizations/analytics/cost`, part of the beta Usage and Cost Analytics API, with the Anthropic Python SDK:

```python
rows = client.beta.organization.analytics.cost.list(
    starting_at="2026-09-01T00:00:00Z",
    ending_at="2026-10-01T00:00:00Z",
    group_by=["model", "cost_type", "token_type"],
)
```

**Columns.** The table stores `row.group.model`, `row.group.cost_type`, `row.group.token_type`, and `row.cost.amount`.

**Row count.** For every model we expect five rows whose cost type is `tokens`, covering each token type such as `cache_read_input_tokens`. Three more rows hold `web_search`, `code_execution`, and `session_usage`.

**Page size.** The loader must not assume that a page holds at most `limit` rows. The `cost_type` and `token_type` splits fall outside `limit`, so pages may be larger.

**Room for more dimensions.** `group_by[]` allows five dimensions, but `cost_type` and `token_type` are not counted. This query uses one slot, for `model`, which leaves four. The usage endpoint offers neither of the two splits.

**Request counts.** The table has no request column. As soon as a cost query groups by `cost_type` or `token_type`, `requests` comes back `null` in all rows. Counts come from a separate usage endpoint query.

**Priority Tier traffic.** For an organization with a Priority Tier commitment, the `web_search` rows deserve attention: web search on requests served under the commitment is still billed at the standard rate. Requests that exceed the committed capacity are served and priced at the standard tier.